# Decision guide: which combining keyword fits this field?

JSON Schema has four keywords that build one schema from others: `anyOf`, `allOf`, `oneOf` and `not`. Structured outputs on the Claude API, which hold Claude's JSON to a schema, accept only the first two, and each has exceptions. Some rules differ on Claude 5.5 and earlier models.

**The value has several possible shapes.** Use `anyOf`. If your draft says `oneOf`, rename it, since `oneOf` returns a 400 error. Put `type` and `properties` inside the branches: in the same schema object as `anyOf`, they also cause a 400 error. Annotations such as `title` and `description` may stay beside it.

**The value must satisfy several schemas at once.** Use `allOf`, after two checks. The schemas must not conflict, as they would with different `type` values. And once the list has two or more schemas, none may directly contain `$ref`, `anyOf` or `allOf`. Failing either check produces a 400 error.

**The value must avoid some schema.** `not` is unsupported and returns a 400 error.

**The value may be null.** A plain field needs no combining keyword. Write a type list such as `"type": ["string", "null"]`, and don't use OpenAPI's `nullable`. A schema with `enum`, `const` or `allOf` is the exception: it becomes one `anyOf` branch, with `{"type": "null"}` as the other.

This seat-preference field applies the first and last rules together:

```json
{
  "description": "Seat preference, or null if the traveler stated none",
  "anyOf": [
    { "type": "string", "enum": ["aisle", "window"] },
    { "type": "null" }
  ]
}
```